An accounting intern opens a spreadsheet of blockchain wallet addresses from his manager and finds two of its three columns empty. He wonders whether the export failed.

It did not. The file came from the `tres-export-3rd-party-contacts` skill in the TRES Finance plugin for Claude Code, and its "Contacts" tab is built that way on purpose. Contact Name and Contact Tag are left blank for the user to fill in: Claude extracts, deduplicates and enriches the addresses, and a person labels them. Contact Address is already filled, holding each address identifier in its original casing.

The rows are sorted by total fiat volume (inflow plus outflow) in descending order. The workbook's "Address details" tab uses the same order, so the intern can look at the same row there for activity figures while he types names into "Contacts".